**Q: I opened `subscriptions/listen` against my MCP server, but progress updates for my tool call never show up on it. What is that stream actually supposed to carry?**

It carries change notifications only. In Model Context Protocol (MCP) specification revision 2026-07-28, a client using `subscriptions/listen` opts in to specific types: `toolsListChanged`, `promptsListChanged`, `resourcesListChanged` and `resourceSubscriptions`. The server acknowledges, and it tags the notifications with `io.modelcontextprotocol/subscriptionId`.

Progress updates are request-scoped, meaning they belong to one particular request. Such notifications, including `notifications/progress` and `notifications/message`, keep flowing on the response stream of the request they relate to and are not sent on the `subscriptions/listen` stream. Read the response stream of your tool call and you'll be looking in the right place.